**Putting Claude's Slack behavior into configuration files**

Claude's behavior in Slack can be written down in configuration files and reviewed alongside infrastructure. The files are Terraform files, and your team doesn't have to make the Claude Tag API calls itself, because Anthropic's Terraform provider makes them. Only Claude Enterprise organizations can use this, since the Claude Tag API is limited to them. The API is also a beta, identified by the header `experimental-claude-tag-2026-10-21`. The provider resources that do the work are named `anthropic_beta_claude_tag_*`.